Claude Sonnet 5.5 is the starting model with the shortest route to Claude Sonnet 5.6, since Messages API code from other models needs more steps. Two changes matter most. Thinking can no longer be disabled, and edits to earlier conversation turns return errors by default. Effort, the request parameter that controls how much the model thinks, now defaults to `medium` in place of `high`. The price per token stays where it was.